**Say Claude Fable 5.1 is halfway through a five-part job and hits a question or a blocker. How do I keep the whole thing from stalling?**

Add Anthropic's "Delivering work" block to the system prompt. It defines the user's request as the deliverable and gives Claude Fable 5.1 an order of operations for mid-task questions:

1. Complete everything that doesn't hinge on the answer.
2. State the assumption it chose for the rest.
3. If a wrong guess would be unsafe or would render the work useless, ask the question instead, at the end of a turn that also hands over the progress made.

Blockers get similar treatment. With one of your five parts blocked, the instruction is to finish the other four in full and report exactly what was omitted and why. Scaling the task down remains the user's decision.